Tuesday's downtime file never arrived, and a continuous improvement engineer fears the history will now show a day with zero minutes lost, which would look like the best day of the month.

In the Claude for Manufacturing plugin, the `morning-plant-pulse` skill avoids that. It builds one day record for each production day, with every field filled according to the contract in `shared/contracts/pulse-day-record.md`. The record's key joins the site and the date:

```
<site>_<YYYY-MM-DD>
```

When an export is missing, the record is marked `data_complete: false` and the gap is named. Its metrics are stored as null, never as zero. Tuesday therefore appears in the trend as a gap with a stated cause, and the engineer does not have to explain away a perfect score that never happened.